**Plan: my CLI polls `/login-status` until the web server finishes Sign in with Claude, and the server verifies `state`. See any holes?**

There is a serious one. A matching `state` confirms that the callback answers a request, but it doesn't show who approved that request. An attacker can start a sign-in from their own copy of your CLI, send the link to someone else, and be signed in as that person once they approve.

So in Sign in with Claude (beta), don't receive the callback on your back end and send the result to a waiting app, by polling or any other means. Complete the sign-in on the device that started it: the app creates `state`, `nonce` and the code verifier, receives the callback, and checks `state` and `iss` itself.